To read any message arriving over Zoom WebSockets, a handler can rely on four fields that the Zoom plugin's WebSockets event reference says all events share. The event type identifier is a string in `event`. The timestamp is a number in `event_ts`, expressed as Unix time in milliseconds. The Zoom account ID is the string `payload.account_id`, and the event-specific payload sits in `payload.object`. The reference, part of Anthropic's knowledge-work-plugins repository, calls this shared shape the event structure:

```json
{
  "event": "event.type",
  "event_ts": 1706123456789,
  "payload": {
    "account_id": "abcD3ojkdbjfg",
    "object": {
      // Event-specific data
    }
  }
}
```